A DevOps engineer sees Claude run `head deploy.yml` and then edit the file straight away. On another file, Claude ran `cat app.conf | grep port` and still opened the file with Read before editing. He wonders why the two differ.

Claude Code lets Claude skip a separate Read when it has already viewed the file through one of these Bash commands: `cat`, `nl`, `bat`, `batcat`, `head`, `tail`, `sed -n 'X,Yp'`, `grep`, `egrep`, `fgrep`, or `rg`. The command has to target one file and use no pipes or redirects. The `head` call qualified; the piped command did not.

There is one more exception. If the command printed none of the file's text, for example a `grep` with no matches, the Edit tool's read-before-edit check still applies.